Syncing only the intended Claude Managed Agents definitions takes two habits. One is spelling out every file path, since a directory or `.` gets walked and any resource-shaped file in it is created too, such as `skills/*/SKILL.md` or `agents/*.md` from a Claude Code plugin that nobody reviewed. The other is reading the plan first. A preview that lists every field and changes nothing comes from `ant apply --dry-run -v <files>`. After that, `ant apply <files>` prompts and creates, and the same command is repeated whenever the files are edited.